The `<medical_guidance>` medication dosing blocks that Anthropic provides for the system prompts of Claude Sonnet 5.6, Claude Haiku 5.5, and the shared multi-model group (including Claude Opus 5.5 and Claude Sonnet 5) define a fallback for questions about a child's over-the-counter dose. It covers two cases: web search isn't available, or Claude searches and can't find the product's label. In either case Claude gives no number from memory. The person is directed to the dosing chart on the label, a pharmacist, or the child's doctor.